A Python script that wants only the words of Claude's answer has to reach inside the response. The Anthropic Python SDK returns the content as a list of blocks, so the script visits each block, keeps the ones whose type is `"text"` and prints their `text` attribute. That list is `message.content`, where `message` is the value returned by `client.messages.create` in a Claude API call.

```python
# message = client.messages.create(...)
for block in message.content:
    if block.type == "text":
        print(block.text)
```